# Four Mistaken Assumptions About Request Structs in the Anthropic Go SDK

**"Zero values are always dropped."** The rule differs by field. The SDK applies `omitzero` semantics, taken from the Go 1.24+ `encoding/json` release, to request fields. Some fields have the `omitzero` tag and others don't, so the type and tag decide whether a zero reaches the body or query of a Claude API call.

**"The SDK will complain if I forget a required field."** It performs no such check on body or query fields. A `MessageNewParams` with no `MaxTokens` assignment is sent with `0` in that position. The API can take the `0` as valid and return no output.

**"Leaving a field alone sends `null`."** An unset `param.Opt[T]`, the type behind most optional primitives, is omitted. Sending JSON `null` takes an explicit helper, and the helper depends on the field's type. Use `param.Null[T]()` for a `param.Opt[T]` and `param.NullStruct[T]()` for a struct. With an illustrative request `p`:

```go
p.Name = param.Null[string]()       // null in place of a string
p.Point = param.NullStruct[Point]() // null in place of a struct

param.IsNull(p.Name)  // true
param.IsNull(p.Point) // true
```

**"A getter on a request union always gives me something to write to."** A request union is a struct whose `Of`-prefixed fields represent alternatives. Its accessor methods return a pointer to a subproperty if that subproperty is present. Confirm that the pointer is non-nil before mutating through it, as this illustrative `animal` union shows:

```go
address := animal.GetOwner().GetAddress()
if address != nil {
	address.ZipCode = 94304
}
```